Hana leads four engineers at an online bookstore. One sets up cloud accounts, one watches for odd traffic patterns, one is on call for outages and one writes reports. She wonders whether Elastic's add-on for Claude has something for each of them.

The Elastic plugin for Claude includes these skills, each a named capability for one kind of task:

- cloud-onboarding and cloud-provisioning handle Elastic Cloud organizations and infrastructure.
- elasticsearch-anomaly-detection creates and manages Elastic ML anomaly detection jobs.
- elasticsearch-anomaly-detection-explainer explains the scores and results of anomaly detection.
- elasticsearch-cluster-health diagnoses a cluster that is not green.
- elasticsearch-esql writes and runs queries in ES|QL, the Elasticsearch Query Language.

The first pair suits the account engineer, the anomaly pair suits the traffic watcher, cluster health suits the on-call engineer, and ES|QL suits the report writer. All six appear on the plugin's listing in the Claude plugin marketplace.